**Asking Claude about a picture hosted on the web**

For an image that already has a web address, the request can carry the link in place of base64-encoded data. With the `ant` CLI, the YAML below gives Claude Opus 5.6 a `user` message made of an `image` block followed by a question. The Messages API option that makes this work is the `url` source type.

```bash
ant messages create <<'YAML'
model: claude-opus-5-6
max_tokens: 1024
messages:
  - role: user
    content:
      - type: image
        source:
          type: url
          url: https://platform.claude.com/docs/images/vision-example.jpg
      - type: text
        text: What is in the above image?
YAML
```